Reviewers at a city tour-booking company reject any pull request whose changes can't be explained. Matteo must move the company's itinerary-email writer to a newer Claude model, and he expects an automated tool to hand him a silent pile of edits.

`/claude-api migrate`, a subcommand of the `claude-api` Agent Skill bundled with Claude Code, explains each change and the reason for it as it edits. It also flags prompts that might behave differently on the target model: those for length control, tool triggering, subagents and instruction following. Matteo's "keep emails under five sentences" instruction is a length-control prompt.

The run ends with a checklist of things Matteo has to verify himself. It typically lists integration tests, prompts that control length, and new baselines for cost and rate limits.